**Q: Zoom RTMS transcripts: will turning language detection off lock them to the language I asked for?**

Yes. Send `enable_lid: false` in the transcript media handshake, and RTMS stays on the language in `src_language` without auto-switching. That behavior is documented in the RTMS data types reference of the Zoom plugin's rtms skill, found in Anthropic's knowledge-work-plugins repository.

The two fields involved are `src_language`, the fixed transcription language you request, and `enable_lid`, the boolean that controls Language Identification. The `false` value must actually be present in the handshake. If `enable_lid` is missing, or set to `true`, RTMS is able to move to another language automatically partway through transcription.